A podcast transcription backend on Azure holds Microsoft Entra tokens for several applications. Its developer wants Claude access granted only by tokens meant for the Claude API, and is unsure whether to enter a GUID or an `api://` address.

Under Workload Identity Federation, a federation rule decides which tokens may be exchanged for an Anthropic access token. The rule's `audience` must equal the token's `aud` claim exactly, which makes it reject tokens issued for other applications.

The right value depends on the token version. For v2.0 tokens, `aud` is the client ID of the app registration that represents the Claude API audience. For v1.0 tokens, `aud` is the identifier URI passed as `resource`, for example `api://<APP_ID>`. Copying `aud` from a decoded token into `match.audience` gives the exact value in both cases.